Log alerts at a film post-production house filter on the image name `mcp-proxy`. A developer is replacing the old link between Claude and the render queue, and wants the alerts to keep firing afterward.

The filter has to change, because MCP tunnels in Claude Enterprise name their images differently by generation. The research preview's Helm chart 2 calls its proxy image `mcp-proxy` and has no tunnel client image. The current release calls the proxy `tunnel-gateway` and has a second image, `tunnel-client`. The developer therefore points the proxy alert at `tunnel-gateway` and writes a new alert for `tunnel-client`, since chart 2 offers nothing to copy it from.

Anthropic's release workflow signs both current images and the chart. Helm, Argo CD, and Docker don't check these signatures, so the developer checks them before each install or upgrade.